**Q: Ways to group competitors in the anthropics/financial-services competitive-analysis skill?**

There are four lenses, set out in Step 4 (competitor mapping), and Claude is to group by whichever one fits:

- By business model: platform, vertical or horizontal.
- By segment: enterprise, SMB (small and medium-sized business) or consumer.
- By posture: direct, adjacent or emerging.
- By origin: incumbent, disruptor or new entrant.

If the user hasn't specified a grouping, the skill calls this a good decision for `ask_user_question`, the tool Claude uses to put questions to the user. A user who thinks of rivals as incumbents and new entrants, for example, could choose the origin lens at that point.